**Does the `cmek` feature in Enterprise Frontier Safeguards only count when the customer owns the key? We, the platform, would be holding it.**

Either party can hold it. In a user profile's `programs.efs.features`, which lists what a customer's Enterprise Frontier Safeguards (EFS) approval covers, `cmek` lets the customer's traffic use an encryption key held by your platform or by the customer.

The `storage` feature follows the same pattern for buckets: it lets the customer's traffic use a bucket that your platform or the customer holds. The two are reported separately, each as `active` or `inactive`, so read `cmek` for the key and `storage` for the bucket after retrieving the profile with `GET /v1/user_profiles/{id}`.